# Questions and answers on fireworks in the Theme examples plugin

Theme examples, a plugin in Anthropic's `claude-plugins-official` repository, paints themes behind the Claude Code desktop window and can play a short fireworks show over them.

**What starts a show?**
Two things do: typing `/fireworks`, and Claude saying "merged". One show runs at a time.

**Can the automatic show be stopped?**
Yes. `/fireworks auto off` disables the show that goes off on "merged", and `/fireworks auto on` restores it. With the automatic show off, `/fireworks` typed by hand still sets one off.

**Does watching for "merged" mean that the plugin reads the conversation?**
According to its README, the plugin looks at what Claude says for that one word and keeps none of it. The README also states that no text of the user's prompt is read, that the only environment variable read is the desktop app's id for the session, and that nothing is sent anywhere.

**What happens under reduced motion?**
If the system asks for reduced motion, the bursts stay hidden on purpose and every scene rests in a composed picture. With no theme set, a show still lays its own night sky over the window for its few seconds under that setting.

**What if another backdrop mod is installed?**
The show ends on a bare window, which remains until the other mod sets its backdrop again. A theme preview ends the same way. A related limit concerns clearing: because a Claude Code session has one theme at a time, clearing a theme on newer versions of Claude Code clears whichever theme stands, including one from another plugin.